**Handing a live message thread to another key or account**

*We're moving from a legacy workspace key to service accounts. Will conversations already running as message threads survive the switch?*

They can't be continued under the new identity. A message thread (Claude API beta, `message-threads-2026-08-12`) belongs to its creator. One created with a workspace key (legacy) stays with that key, and a continue request from a different organization, workspace, user or service account fails with a 404 `thread_not_found`.

Either finish existing threads with the old key, or resend each full conversation in a new create request from the service account and continue from there. Claude Platform on AWS has a matching rule: sign every request of a thread with credentials for the IAM role or IAM user that created it.